**Worked example: an AI tool that touches clinical trial patient data**

Suppose a clinical data management team plans an AI tool that will work with patient data from a clinical trial. Anthropic's Enterprise AI Transformation Guide for Life Sciences addresses this situation, and its recommendations can be applied step by step.

*Identify the frameworks.* The guide says that when AI touches patient data in clinical trials or real-world evidence, privacy frameworks may apply, including GDPR in Europe and HIPAA in the United States. The team checks whether either one does.

*Shape the design.* Patient data minimization and purpose limitation are to be treated "as design principles, not afterthoughts," so the team considers both while it designs the tool.

*Put the safeguards in place.* The guide recommends four: appropriate agreements with vendors who access protected data, encryption in transit and at rest, role-based access, and breach-notification procedures.

*Link the tool to governance.* In the guide's governance framework, access controls determine who can use AI systems and which data they can reach. The team therefore assigns role-based permissions that match responsibilities and data sensitivity. Its usage guidelines spell out acceptable applications and explicitly prohibit problematic ones. The guide's examples are putting confidential IP or patient data into public AI models and making consequential decisions without human review.

*Review the vendor.* If the vendor is Anthropic, the team can consult the Trust Center, where Anthropic publishes certifications, sub-processors, and data-handling commitments. Those commitments include the availability of HIPAA-eligible offerings to customers who execute a Business Associate Agreement.